**The 3-minute mark for shell commands and the prompt cache**

A prompt cache can expire during a long-running shell command. To prevent that, the November 4, 2026 release of Claude Code, 2.1.318, set a 3-minute mark: a shell command still running at that point is moved to the background. No provider was excluded from the rule. The agents that this behavior covers are background subagents.